**What's the minimum I have to pass to mount a GitHub repo in Claude Managed Agents? And will my token show up when I fetch the session later?**

Three fields are required on the resource entry. `type` is the string `"github_repository"`, `url` is the GitHub repository URL, and `authorization_token` is a GitHub Personal Access Token with repository access. The token is never echoed in API responses, so it won't come back to you in anything the API returns. The other two fields, `mount_path` and `checkout`, are optional. A minimal entry for the `resources` array of `client.beta.sessions.create()` in TypeScript looks like this:

```ts
{
  type: 'github_repository',
  url: 'https://github.com/owner/repo',
  authorization_token: process.env.GITHUB_TOKEN,
}
```